**Narrowing the per-user token report**

A Claude Enterprise per-user token query covers all models and all products until it is narrowed. Particular people are selected by tagged user ID in `user_ids[]`, models in `models[]`, product surfaces in `products[]`, and Slack channels in `slack_channel_ids[]`. Inference mode, `fast` or `standard`, goes in `speeds[]`. The context-window pricing tiers `0-200k` and `200k-1M` go in `context_windows[]`. Regions go in `inference_geos[]` as `us`, `global`, or `not_available` when the region is unset. No array may exceed 100 items. These filters belong to the legacy Claude API endpoint `GET /v1/organizations/analytics/user_usage_report`.